An agent that streams tool calls and uses strict tool use or structured outputs can meet refusals that no second model ever sees. If the refusal lands while a streamed tool-use block is still open, the retry falls to the developer, who also redeems the fallback credit. A schema on the request rules out a fallback in some cases, and an excluded refusal category always does. These are limits of server-side fallback, the beta that the Claude API enables through `fallbacks`.